`sonnet` in Claude Code received a breaking change in version 2.1.354. Sonnet 5.6 gives an error if the variable `CLAUDE_CODE_EXTRA_BODY` sets thinking to `disabled` or to `between_tools`. There are two ways out: drop that thinking setting from `CLAUDE_CODE_EXTRA_BODY`, or pin Sonnet 5.5, which accepts `between_tools`.